**Q: A 24-hour accepted token lifetime feels loose. Couldn't our App Service just ask Azure for fresher tokens and keep Anthropic's limit short?**

It can't. Azure issues managed identity tokens with as much as 24 hours between `iat` (issued at) and `exp` (expiry), caches each resource's token for that window, and gives you no way to force an early refresh. So the federation issuer, the record that registers your Microsoft Entra tenant for Workload Identity Federation with the Claude API, needs this setting:

```json
"max_jwt_lifetime_seconds": 86400
```

Your concern is valid: with the longer accepted lifetime, a leaked Entra token remains exchangeable for longer. Match tightly on the identity's `oid` claim in the federation rule, and disable that rule if a token leaks.